# Anatomy of the initiating-coverage financial model

In Anthropic's financial-services GitHub repository, the equity-research plugin includes a skill called initiating-coverage, which builds a first-time coverage report in five tasks. The second task, Financial Modeling, yields an Excel workbook with six essential tabs.

The Revenue Model tab breaks revenue down twice. One breakdown is by product and has 20-30 rows, and the other is by geography and has 15-20 rows. Both are required.

Three tabs correspond to the three financial statements. The Income Statement is a full P&L (profit and loss statement) of 40-50 line items, spanning 3-5 historical years and 5 projected years. The Cash Flow Statement sets out operating, investing and financing activities. The Balance Sheet sets out assets, liabilities and equity. Each of the last two shows historical and projected figures and includes all line items.

The remaining two tabs are Scenarios and DCF Inputs. Scenarios is a comparison table of Bull, Base and Bear cases, and each case uses different parameters. DCF Inputs, where DCF stands for discounted cash flow, is prepared for the valuation done in Task 3.

The workbook is the only deliverable of Task 2, saved as `[Company]_Financial_Model_[Date].xlsx`. The skill tells Claude to add no completion summary or other document, to avoid simplified or abbreviated versions, and to skip none of the six tabs. Task 1, Company Research, follows the same single-file rule: its one output is `[Company]_Research_Document_[Date].md`, written with no required section shortened or left out.